**Ticket thread: "Please let me link our staff org for EFS"**

*Request from Tomás, IT operations.* Our product serves Claude to customers, and they have Enterprise Frontier Safeguards (EFS, in beta). I'm admin of the separate organization our employees use. I'd like to link it today so staff get EFS too. While I'm in the settings, should I switch on HIPAA readiness?

*Reply from Wen, platform admin.* Leave HIPAA readiness off. It can't be turned off again, and an organization that has it on can't get EFS at all.

You also can't make the link yourself. Our customers having EFS doesn't change the requirement: whoever links must be an admin of the organization carrying customer traffic and of each organization being linked. I'm admin of both, so I'll do it.

*Tomás.* Does that mean you handle everything from here on?

*Wen.* No. When the link is in place, you can set up EFS yourself in the Claude Console. The Verification Portal is stricter: after linking, changes there can be made only by a person who is an admin of all the linked organizations, so those will come through me unless you get admin rights on the customer-traffic organization.

One question has to be answered before I link. Does anyone here plan to apply to the Cyber Verification Program? Linking can rule out some of its access levels, and the link can't be undone. If an application is planned, we ask our Anthropic account team first.

*Tomás.* I'll ask the security team and update this ticket.